**Meltwater MCP server on the Claude marketplace: ten tools, correct?**

Correct. The Claude marketplace listing for Meltwater names ten tools, and they fall into three groups by prefix. One tool stands alone: `explore_plus_list_searches`. Six begin with `listening_`, among them `listening_create_search` and `listening_list_filter_sets`. The remaining three begin with `unified_retrieval_`, for example `unified_retrieval_query_gen_tool`. The server that provides these tools connects AI tools and workflows to Meltwater's media and social intelligence, and the listing says that using it requires an active Meltwater subscription.